**`anthropic` and `set_by_server` in Claude Tag sessions**

On a Claude Code self-hosted runner, the `auto mode server check` log line can end `off reason=anthropic` or `off reason=set_by_server`. For a Claude Tag session, meaning a channel session in a scope that an Owner routed to the environment, either reason can appear when Anthropic hasn't turned auto mode's server-side review on for your Claude Tag sessions. In that case, leave your setup as it is. Self-hosted environments are in public beta on Team and Enterprise plans. The check needs v2.1.341 or later on runner and session; its wording can change in any release.